The active profile in Claude's `ant` CLI is the stored sign-in used by any command that doesn't name a profile, including `ant auth login` itself. It is `default` until you make another profile active. A sign-in that names a profile, through `--profile` or the `ANTHROPIC_PROFILE` environment variable, makes that profile the active one.

```bash
# An asterisk marks the active profile:
ant profile list

# Return to default:
ant profile activate default
```